An exit code of 0 from `openshell status` proves nothing about the OpenShell gateway, because the command returns 0 even when none is configured. The check to rely on is:

```
openshell sandbox list
```

Alongside that, the host needs Docker 28 or later and an OpenShell CLI at 0.1.x, as the 0.0.x releases use a different CLI. Installing OpenShell with the README's pinned command adds a system package and launches the gateway as a user service, so the runbook has Claude get the user's permission first. These conditions apply to `openshell/`, the NVIDIA OpenShell demo for Managed Agents in claude-quickstarts.